Small libraries pay for their own Claude usage in a catalog-description tool. One weekend the job that renews customer credentials crashes, yet Monday's server-side batch of book blurbs is still charged to the right libraries. The developer wants to know why.

The explanation is operator-only authentication, the default in Linked billing (part of the Claude Platform OAuth beta). In this mode, your operator service account can bill any linked customer without that customer's OAuth access token. The request names the customer's user profile, the record to which their Claude organization is connected, and sets `bill_to: "user_profile"` in `billing_policy`. Since the access token plays no part, billing keeps working after it expires.

The same property carries a risk. The service account can bill every linked library, so a bug that names the wrong user profile can charge one library for another's blurbs.